Access, governance and interoperability are the three things Anthropic puts first while bringing together the best technologies, according to a company quoted on Anthropic's life sciences page. That company holds that "AI in R&D only works through an ecosystem" and that Anthropic is getting this right. It also claims more than a decade of trust from scientists as their source of truth for experimental data. The testimonial belongs to Benchling.